**Replacing the serving CA**

The serving certificate authority (CA) of Claude Code's self-hosted Agent Proxy has to be replaced whenever the proxy's listener certificate is renewed. The reason is that the CA script deletes the serving CA's key. To produce the replacement, run the CA script with `DEST` set to a new folder. From its output, use only the new `serving-ca.crt`, `tls.crt`, and `tls.key`. Delete the folder when you finish, since it still contains private keys.